# Worked example: mounting a receipt in a Managed Agents session

A developer has a Managed Agents session on the Claude API and has already uploaded a PDF receipt, whose ID is `file_011CNha8iCJcU1wXNR6q4V8w`. She wants the file to appear in the container under a readable name. The beta Add Session Resource endpoint does this, and she calls it with curl, keeping the session ID in `$SESSION_ID` and her key in `$ANTHROPIC_API_KEY`:

```bash
curl https://api.anthropic.com/v1/sessions/$SESSION_ID/resources \
    -H 'Content-Type: application/json' \
    -H 'anthropic-version: 2026-10-21' \
    -H 'anthropic-beta: managed-agents-2026-04-01' \
    -H "Authorization: Bearer $ANTHROPIC_API_KEY" \
    -d '{
          "file_id": "file_011CNha8iCJcU1wXNR6q4V8w",
          "type": "file",
          "mount_path": "/uploads/receipt.pdf"
        }'
```

Two of the headers concern versions: `anthropic-version` is set to `2026-10-21`, and `anthropic-beta` names the beta `managed-agents-2026-04-01`.

Her choice of `mount_path` is what gives the readable name. The parameter is optional and accepts null or a string between 1 and 4096 characters long. Had she left it out, the default pattern `/mnt/session/uploads/<file_id>` would have put the receipt at a path ending in its file ID.

A 200 response holds a `BetaManagedAgentsFileResource` object like this one:

```json
{
  "id": "sesrsc_011CZkZBJq5dWxk9fVLNcPht",
  "created_at": "2026-03-15T10:00:00Z",
  "file_id": "file_011CNha8iCJcU1wXNR6q4V8w",
  "mount_path": "/uploads/receipt.pdf",
  "type": "file",
  "updated_at": "2026-03-15T10:00:00Z"
}
```

The object shows two different identifiers. Its `id`, here `sesrsc_011CZkZBJq5dWxk9fVLNcPht`, belongs to the resource, while `file_id` repeats the ID she sent. The fields `mount_path` and `type` match her request, and `created_at` and `updated_at` are timestamps.